Twelve prospects should mean twelve different first lines, each built on the individual company's own trigger (the specific fact that prompts the outreach). Where a company has none, the email stays shorter and is honestly cold. The alternative, filling fields such as `{{first_name}}`, `{{company}}` and `{{industry}}` into one template, is refused because recipients spot it at once, and a message that could go to any company with two words changed is not personalized. This is the position of outreach-composer, a skill in Anthropic's Small Business plugin.